**Where `CLAUDE_CODE_AUTO_MODE_SERVER=1` doesn't override**

`CLAUDE_CODE_AUTO_MODE_SERVER=1` does not override `CLAUDE_CODE_DISABLE_EXPERIMENTAL_BETAS` when sessions on a Claude Code self-hosted runner call the Anthropic API directly or through `HTTPS_PROXY`. In those setups, getting auto mode's server-side checks requires removing `CLAUDE_CODE_DISABLE_EXPERIMENTAL_BETAS`, which you should do once any proxy in the path accepts beta features. Self-hosted environments are in public beta on Team and Enterprise plans.